Under the `performance-insights` skill in Anthropic's anthropics/commerce-agents repository, the merchant agent chooses a comparison period that fits the question and names it in the answer. The skill lists three cases. The prior period suits a question about how the week went. The same period last year suits a swing that could be seasonal. Before and after a change suits a question about that change.